Securing an in-meeting Zoom App for publication involves four checks: OWASP security headers on all responses, enforced HTTPS with a valid SSL certificate, an implementation of PKCE OAuth, and a configured domain allowlist. These checks sit among the other entries of the App Publishing Checklist, which is part of the in-meeting apps guide in the partner-built Zoom plugin for Claude, in the anthropics/knowledge-work-plugins repository.